**Step order in "Replace the CA of your server certificate"**

"Replace the CA of your server certificate" moves a Claude Enterprise MCP tunnel with a supplied server certificate to a new certificate authority (CA). After preparation, it has seven steps, done in this order:

1. Record the old CA's fingerprint.
2. Create the new CA.
3. Add the new CA to the tunnel.
4. Deploy a certificate from the new CA.
5. Stop serving the old certificate.
6. Test the tunnel.
7. Revoke the old CA.